A data analyst named Leila wants to feed the results of her company's customer lookup tool into a script, but the tool only returns nicely formatted text that her code has to pick apart. According to the best practices reference in the mcp-builder skill of Anthropic's anthropics/skills repository, every MCP tool that returns data should support both JSON and Markdown response formats. JSON is the one meant for her case, programmatic processing, and it is selected with `response_format="json"`. In that format the tool should return machine-readable structured data, include all available fields and metadata, and keep field names and types consistent. Leila asks the server's author to add the JSON option next to the existing Markdown output.